**Why the oldest record starts mid-task**

A hotel chain's developer opens the earliest Claude conversation her export returned. Its start time is later than the employee recalls, the previous week's conversations are absent, and a few messages show no content.

Each oddity follows from how the Compliance API lists local sessions, meaning conversations on users' machines in a Claude Enterprise organization. A session is listed only if at least one of its Claude API calls was captured. Sessions that ended before capture started for the organization never appear. For a session already running at that moment, `created_at` gives the time of its first captured call, not the time the user opened it.

Being listed does not guarantee full content either. Individual messages can be marked unavailable, for example when Anthropic's data-handling policies withhold them, so the export must tolerate such gaps.